An export menu in a dog-boarding kennel's back-office app offers Slides, Spreadsheet, PDF and Word. The developer's first draft passes the bare extension, something like `"docx"`, and hopes Claude Platform understands which document helper is meant.

On the Messages API, those helpers are Anthropic's pre-built Agent Skills, sets of instructions and files that Claude loads for a given task. A request names one with an object of three fields inside `container.skills`: `type` is `"anthropic"`, `skill_id` is an ID such as `pptx`, `xlsx`, `pdf` or `docx`, and `version` is `"latest"`. Only the middle field varies with the menu choice, so a small Python helper covers all four:

```python
def container_for(skill_id):
    return {"skills": [{"type": "anthropic", "skill_id": skill_id, "version": "latest"}]}

container_for("pptx")
# {"skills": [{"type": "anthropic", "skill_id": "pptx", "version": "latest"}]}
```

The same `client.messages.create(...)` call must also list `{"type": "code_execution_20260521", "name": "code_execution"}` in `tools`.